**Q: I remember Bolt.new's CEO calling Claude Sonnet 4 their main model for generating code around the time the 1M context window came out. Is that accurate?**

A: Yes. Bolt.new integrates Claude into its browser-based development platform, and Eric Simons, its CEO and Co-founder, was quoted in Anthropic's August 12, 2025 announcement. He said: "Claude Sonnet 4 remains our go-to model for code generation workflows, consistently outperforming other leading models in production." On the larger window, he added: "With the 1M context window, developers can now work on significantly larger projects while maintaining the high accuracy we need for real-world coding." The comparison with other models is Simons's claim, based on Bolt.new's production use.